A logistics planner runs route optimization jobs that take many minutes. During a brief API overload, a request fails, the agent loop exits, and its cleanup code kills a job that was nearly done.

The jobs are async tool calls on the Claude Messages API: each gets a `running` result first and its outcome later, so the loop must survive until then. The Anthropic SDK retries a failed request 2 times by default. Anthropic's example Python async tool loop sets its client to retry up to 10 times, so that a short API overload doesn't end the loop while a call is running. Those 10 retries usually take under a minute, or longer if the API says how long to wait. If the last retry also fails, or the SDK doesn't retry the error, the example loop ends and stops the running work.